Detection rules built on the Activity Feed of Anthropic's Compliance API have a known blind spot concerning the Security posture page, where organizations keep attestations for security controls. The feed does not record each time that page is turned off or on. A rule written to catch those toggles can therefore miss them and should not be relied on for that purpose.